**`task_budget` and the word "advisory"**

`task_budget`, nested under `output_config` in a Claude Messages API request, sets a token budget whose scope is a full agentic loop. The feature is called task budgets, and the parameter's full path is `output_config.task_budget`. Anthropic describes the budget as advisory. It is a different setting from `max_tokens`, the limit on a single response that can end that response with a `stop_reason` of `max_tokens`.